A freelance developer named Tomás has inherited a client's project with no documentation. He doesn't know what the database holds, one lookup runs slowly, and the client wants a new feature added. The data lives in MongoDB, and he wonders whether a single add-on for Claude covers work this varied.

The MongoDB plugin in the Claude plugin marketplace on claude.com lists uses that match his tasks. According to its listing, the plugin is used to connect to databases, explore data, manage collections, optimize queries, generate reliable code, implement best practices and develop advanced features. The list ends with "and more."

For Tomás, connecting to databases and exploring data address the unfamiliar contents, optimizing queries addresses the slow lookup, and generating reliable code and developing advanced features address the client's request. These uses are the listing's claims about the plugin, which is at https://claude.com/marketplace/plugins/mongodb.